**`rbac_group_order`**

`rbac_group_order` is an array of strings in the Claude Code managed settings configuration. It holds the ID of every RBAC Group that has settings, with the highest-precedence group first, and deleted groups are included. The Claude API returns it from `GET /v1/organizations/claude_code/managed_settings/configuration`, a beta endpoint available to Claude Enterprise organizations only. An order with a single group looks like this:

```json
"rbac_group_order": [
  "rbac_group_012rppKaSVsmTo6NqRDXQXNF"
]
```